**Version history in Claude Docs opened on top of my text, and tabbing from the toolbar skips it. Bug?**

It's a current limitation tied to the width of the artifact panel, the area where the doc is displayed. When that panel is too narrow to fit version history beside the text, Claude Docs opens version history over the text instead. In that layout, pressing Tab from the doc's toolbar doesn't reach it yet. You aren't missing a keypress. The limitation applies to the narrow layout, when there's no room to show the history alongside the doc's text.